The OpenAI Ads by Markifact plugin for Claude includes three components. One is a connector named Markifact, which connects to `api.markifact.com`. The other two are skills: `getting-started`, which gives onboarding and guidance on the plugin's workflow, and `openai-ads`, which works with OpenAI Ads (ads in ChatGPT) through Markifact. All three appear under "What’s included" on the plugin's Claude marketplace listing.